Even with telemetry turned off in Claude Desktop on third-party (3P), conversation text or a credential can reach Microsoft from a Windows device inside a memory dump. The condition is that Windows sends optional diagnostic data on that device. The dump in question is made by Windows, not by the app, after Claude Desktop crashes or stops responding, and the feature that makes it is Windows Error Reporting.